Validate Plugin Marketplace Archive, the Claude Plugins API endpoint that checks whether a zipped plugin marketplace would synchronize into claude.ai, authenticates with an Admin API key. The key needs either the `read:plugins` scope or the `write:plugins` scope. Holding `read:org_audit` or `read:compliance_org_data` does not grant access. The endpoint is for Claude Enterprise organizations only, and not for those with HIPAA readiness enabled.